At a freight-tracking company, a platform engineer keeps a file in version control naming the repositories Claude may use from Slack. He wants that file to be the only way to change them, so he restricted hand edits. A week later, a repository appeared that his file never mentioned.

The Claude Tag API, in beta for Claude Enterprise organizations only, fits a version-controlled list, but it offers no lock. A Claude Tag Bundle, which grants Claude GitHub access wherever it is attached in Slack, has a write access list and a read-only list. People can edit both in claude.ai even when the organization limits manual changes.

His pipeline can detect drift instead. It reads the lists with the Python SDK's `client.beta.organization.claude_tag.bundles.repositories.retrieve`, using an Enterprise Admin API key with the `read:claude_tag` scope, and compares them with the file.